Hundreds of hiking trails on an outdoor app still lack a short description. The backend is written in Go, the text isn't needed until next week, and the developer would like to hand over all the prompts at once instead of managing a pool of workers.

The Message Batches API on Claude Platform takes such a set of Messages API requests and processes it asynchronously at 50% of standard prices. In the Go SDK, `client.Messages.Batches.New` creates the batch, with one entry per trail:

```go
batch, err := client.Messages.Batches.New(ctx, anthropic.MessageBatchNewParams{
    Requests: []anthropic.MessageBatchNewParamsRequest{
        {
            CustomID: "trail-1",
            Params: anthropic.MessageBatchNewParamsRequestParams{
                Model:     "claude-opus-5-6",
                MaxTokens: 16000,
                Messages: []anthropic.MessageParam{
                    anthropic.NewUserMessage(anthropic.NewTextBlock("Describe a 9 km lakeside loop trail")),
                },
            },
        },
    },
})
if err != nil {
    log.Fatal(err)
}
fmt.Println(batch.ID, batch.ProcessingStatus)
```

The call returns a batch and an error. `ID` identifies the batch in later calls, and `ProcessingStatus` reports its state.